# Which DNS address is that? A lookup guide for sandbox logs

Before a sandbox pod in self-hosted Claude Managed Agents on Kubernetes starts, it tries to connect to addresses that should be blocked. A successful connection stops the start, and the pod's `worker` container logs `refusing to start: this pod can still reach`, followed by the address that answered. The cluster's API Service and cloud metadata services are tested whatever `egress.mode` (the sandbox network setting in `cma-values.yaml`) you chose. The `closed` and `gateway` modes add internet and DNS destinations.

Use this table to identify a fixed DNS address from the log. Each is tested on TCP port 53, in `closed` and `gateway` modes:

| Address in the log | What answers there |
| --- | --- |
| `168.63.129.16` | Azure's DNS |
| `169.254.10.10` or `169.254.10.11` | LocalDNS on Azure Kubernetes Service (AKS) |
| `169.254.20.10` | NodeLocal DNSCache |
| `169.254.169.253` or `fd00:ec2::253` | Amazon VPC's DNS |
| `169.254.169.254` | Google Cloud's DNS |

After you identify the address, ask three questions:

- **Is it a DNS server on the node?** Reaching one, such as NodeLocal DNSCache, keeps a `closed` sandbox from starting on every kind of cluster. AKS also has its own requirements for `closed` mode, which come before any other setup.
- **Is policy enforced for that IP version?** An address such as `fd00:ec2::253` is IPv6, and the network plugin has to enforce policies for IPv6 as well as IPv4.
- **Did one of your rules open it?** A network policy or host firewall rule of your own can allow the address. Exclude sandboxes from that rule.

These are common causes, not a complete list.